Players of an online chess club approve the login screen, the code exchange succeeds, and yet the server can't tell who just arrived. The club's developer had asked for scopes that didn't include `openid`, so the token response came back with nothing that names the player.

In signing in with Claude (a Beta Service, so parameters can change), a single field of the token response identifies the person: `id_token`. It holds the ID token, a signed JWT of claims about the account, and it is returned only when `scope` includes `openid`. No other field, including `access_token`, can stand in for it.

The fix is in the authorization request. Set `scope` to a value that contains `openid`:

```
scope: openid email
```

The chess server then validates `id_token` before reading its claims.